The founder of a small outdoor-gear shop wants two things at once: an assistant inside her app that helps customers find a tent, and something her three employees can ask about stock and listings without digging through spreadsheets. She assumes these are unrelated projects until she finds Claude Commerce Agents, the GitHub repository `anthropics/commerce-agents`.

That repository provides both as separate agents built on Claude. The **shopping agent** is the one a business embeds in its app for customers. The **merchant agent** is the one the business's own staff use to run the back office. Her customer-facing need maps to the first and her staff's need to the second, so she can clone `https://github.com/anthropics/commerce-agents.git` and begin with whichever side matters more to her.